Writing a Zoom access token straight into a database column stores it in plain text, which the Zoom plugin's OAuth token lifecycle guide marks as wrong:

```javascript
await db.query('UPDATE users SET token = ? WHERE id = ?', [access_token, userId]);
```

The guide has the app run the token through encryption first, for example with `encrypt(access_token, CIPHER_KEY)`, and then store the result of that call. It lists this as its fourth best practice, "Encrypt Tokens at Rest".